A Claude Code hook is a script that runs before Claude acts and returns one of three outcomes: allow, ask, or block. Allow and block settle the action with no human involved. Ask pauses the action until the person running the session confirms it. That prompt reaches only the person at the session, so it doesn't fit a case where someone else, such as a release manager, must approve. For that case the hook looks for the approver's recorded approval and blocks the action until the record exists.